**`mcp.internal.example.com` resolves to 10.2.0.15. Which settings let self-hosted Claude Managed Agents connect to it by name?**

Two lists in the settings file need the name. This approach fits a Model Context Protocol (MCP) hostname that resolves into `10.0.0.0/8`, `172.16.0.0/12`, or `192.168.0.0/16`, and yours is in the first range.

```yaml
mcp:
  allowed_hostnames:
    - mcp.internal.example.com
  private_hostnames:
    - mcp.internal.example.com
```

The `mcp.private_hostnames` entry takes no port. Apply the change when both entries are in place.

One warning applies: mark a hostname as private only if you control its DNS records. Whoever controls those records can point your server at other private addresses in your network.